**Which plugin MCP connections survive an edit**

Editing one MCP server entry in a Claude Code plugin does not interrupt the plugin's other servers. On reload, Claude Code reconnects a server whose settings you altered, drops the connection to one you deleted, and leaves untouched servers connected as they were. If you change the `args` of a `db` server, for example, `db` reconnects while an unedited second server stays up. This happens when the user runs `/reload-plugins`, provided that the reload applies.